# Questions and answers: errors from `count_tokens` on the Claude API

**Where does the Claude API's `POST /v1/messages/count_tokens` endpoint put its error code?**
The code sits in the response body at `error.details.error_code`. This endpoint counts the tokens of a Message, including tools, images and documents, without creating the Message.

**Are the endpoint's own codes the only errors a client has to handle?**
No. The general HTTP errors can be returned by any method of the Claude API, and `count_tokens` is no exception.

**Can a counting call fail with a spend limit code?**
Yes. `enforced_spend_limit_reached` is one of the endpoint's codes, and its HTTP status is 429.

**Which codes name documents or media content?**
There are two, `document_text_limit_exceeded` and `media_processing_failed`. Each is delivered with status 400.

**Does `organization_media_urls_disabled` share that status, given that it also mentions media?**
It does not. `organization_media_urls_disabled` is returned with status 403, whereas `media_processing_failed` is a 400.

**What status do the other organization codes have?**
Both `organization_on_hold` and `organization_url_fetch_disabled` are 400 errors. The similar-sounding `organization_url_fetch_disabled` and `organization_media_urls_disabled` therefore differ in status, at 400 and 403.

**Is there a code that mentions Claude Code?**
The code `claude_code_key_creator_not_member` can come back from `count_tokens`, with status 400.

**Why read the code when the status is already known?**
A 400 from this endpoint can stand for `organization_on_hold`, `document_text_limit_exceeded`, `claude_code_key_creator_not_member` or many other codes, and `error.details.error_code` is the field that separates them.